**php-lsp for Claude Code: `.php` files only, correct?**

Correct. `.php` is the one file extension listed as supported by php-lsp, Anthropic's PHP plugin for Claude Code in the `claude-plugins-official` repository. The plugin works through Intelephense, a PHP language server. For files ending in `.php`, Claude Code can use go-to-definition, find references, hover information, and diagnostics, as long as the php-lsp plugin is enabled and `intelephense` is on your `PATH`.